**`client.messages.count_tokens` in Anthropic's Python SDK**

`client.messages.count_tokens` measures the size of a Claude API request. It accepts `model`, `system`, `tools` and `messages`, and the result exposes the count as `.input_tokens`. Calling it as prompts and tool definitions are trimmed shows how prefix bloat (excess content at the front of each request) changes. Below, `SYSTEM_PROMPT` and `TOOLS` are your own prompt and tool definitions:

```python
bloated = client.messages.count_tokens(
    model=MODEL,
    system=SYSTEM_PROMPT,
    tools=TOOLS,
    messages=[{"role": "user", "content": "Is this loss covered under the policy?"}],
)
print(bloated.input_tokens)
```